Home cooks upload a cookbook PDF to a meal-planning app and ask for weeknight dinners. The developer is unsure whether file and question belong in separate messages, and which should come first.

With Claude's PDF support, one user message carries both. Its `content` list starts with the `document` block and ends with a text block holding the question, since placing PDFs before text is a best practice for optimal results. In the Python SDK, with `pdf_data` as the base64-encoded cookbook:

```python
import anthropic

client = anthropic.Anthropic()
message = client.messages.create(
    model="claude-opus-5-6",
    max_tokens=1024,
    messages=[{
        "role": "user",
        "content": [
            {
                "type": "document",
                "source": {
                    "type": "base64",
                    "media_type": "application/pdf",
                    "data": pdf_data,
                },
            },
            {"type": "text", "text": "Which recipes suit a weeknight?"},
        ],
    }],
)
print(message.content)
```

Claude's answer comes back as text blocks in `message.content`.